After Claude gives a wrong conversion in a long meal-planning chat, a home cook on Claude Free reaches for the little thumbs-down icon. He assumes it records just a vote on that one reply. In fact, giving feedback through the thumbs up/down button in consumer products such as Claude Free, Pro and Max causes Anthropic to store the entire related conversation. What is stored includes any content, custom styles or conversation preferences, and it is kept in Anthropic's secured back-end for up to 5 years. Before rating a reply, he can consider that the whole meal-planning exchange, not only the faulty answer, will be saved for that period. Raw connector content is left out of feedback data, though it may be included if it was directly copied into the chat.